# Code review: a systemd unit for the self-hosted Agent Proxy

A teammate drafted the service for Claude Code's self-hosted Agent Proxy (public beta) on a Linux VM, where the proxy's account has `/var/lib/agent-proxy` as its home folder. The review raised five points.

1. **Account.** The draft had no `User` or `Group`. The proxy runs as the non-root account `agent-proxy`, so both lines name it.
2. **Program.** `ExecStart` used a bare `claude`. It needs the full path of the proxy account's own install, followed by `self-hosted-agent-proxy run`.
3. **CA file.** `SELF_HOSTED_AGENT_PROXY_CA_FILE` pointed at the `.crt` file. The right target is `interception-ca.pem`, which combines the interception certificate authority's key and certificate.
4. **Addresses.** The health endpoint was missing. The listener for runners is `:8443`, and the health address is `127.0.0.1:8081`. Paths and port can change if your setup differs, but a port below 1024 needs additional service configuration.
5. **Process handling.** The draft lacked the privilege, stop and restart settings, and did not wait for `network-online.target`.

The approved version, saved as `/etc/systemd/system/agent-proxy.service`:

```ini
[Unit]
Description=Claude agent proxy
Wants=network-online.target
After=network-online.target

[Service]
Type=simple
User=agent-proxy
Group=agent-proxy
ExecStart=/var/lib/agent-proxy/.local/bin/claude self-hosted-agent-proxy run
Environment=SELF_HOSTED_AGENT_PROXY_KEY_FILE=/etc/agent-proxy/agent-proxy-key
Environment=SELF_HOSTED_AGENT_PROXY_CA_FILE=/etc/agent-proxy/interception-ca.pem
Environment=SELF_HOSTED_AGENT_PROXY_TLS_CERT_FILE=/etc/agent-proxy/tls.crt
Environment=SELF_HOSTED_AGENT_PROXY_TLS_KEY_FILE=/etc/agent-proxy/tls.key
Environment=SELF_HOSTED_AGENT_PROXY_LISTEN_ADDR=:8443
Environment=SELF_HOSTED_AGENT_PROXY_HEALTH_ADDR=127.0.0.1:8081
NoNewPrivileges=yes
KillMode=mixed
OOMPolicy=continue
TimeoutStopSec=30
Restart=on-failure
RestartSec=5
RestartPreventExitStatus=78

[Install]
WantedBy=multi-user.target
```

The reviewer added one condition that the unit text cannot show: only root and the `agent-proxy` account may be able to modify the proxy's program, its settings and any request hooks.